**Q: Claude Opus 5.5 flagged a gold color in one of our social tiles but only marked it "medium." Is it wrong, or should I just fix the file?**

Open the file before changing anything. In a visual asset audit, Claude Opus 5.5 can give a color finding only medium confidence when it estimated the color from tone instead of reading a printed hex value. A gold that reads close to #D4AF37 when the guide says #C9A961 may be the old color, but it may also be a shift caused by JPG compression. Similarly, a color that isn't in the guide at all, such as a green in a partner deck for Asia, could be an approved regional variant. Findings like these need a human look.